The Pennylane connector for Claude has two access conditions. The first concerns the subscription: access is limited to paid plans of the Pennylane accounting platform, specifically Essentiel and above. The second concerns the person: each user is held to the permissions they already have in Pennylane, so connecting to Claude does not widen what that user can see.